**My draw calls sometimes fail right after I start camera mode in my Zoom app, then work fine later. What's going on, and how do I fix it?**

You are probably hitting the CEF race condition. Camera Mode in the Zoom Apps SDK Layers API runs in CEF (Chromium Embedded Framework), which takes time to initialize, so draw calls may fail if made too early. The Zoom plugin's Layers API reference (anthropics/knowledge-work-plugins) gives drawing inside an `onRenderedAppOpened` listener as the best approach:

```javascript
zoomSdk.addEventListener('onRenderedAppOpened', async () => {
  await zoomSdk.drawWebView({ x: 0, y: 0, width: 1280, height: 720, zIndex: 2 });
});
```

An alternative is to check the running context and draw once it equals `'inCamera'`:

```javascript
const { runningContext } = await zoomSdk.getRunningContext();
if (runningContext === 'inCamera') {
  // CEF is ready, safe to draw
}
```